A technical writer is documenting a new route for a sample spreadsheet chat app and has two style questions: what to call the SDK object in snippets, and whether the product name can be shortened. The CLAUDE.md of the assistant-ui × Claude Managed Agents quickstart answers both.

The Anthropic SDK client is named `client`, in code and in docs alike:

```
const client = new Anthropic()
```

The product name is never abbreviated to the "CMA" acronym. The accepted forms are "Managed Agents" and "Claude Managed Agents", and the name is spelled out in identifiers and file names as well as in prose. The existing path `lib/managed-agents/reducer.ts` shows the spelled-out form, and the writer follows it when naming anything new.